**Who should cut old turns from a long agent run?**

Overwriting the first fifty messages of a Claude Fable 5.1 run with a summary, while keeping the later turns, looks like an easy way to save space. It has two effects in the Claude API: the thinking blocks after the rewrite fail the prefix check (the requirement that all preceding content be unchanged), and the prompt cache is invalid from the rewrite forward. Leave the history append-only and hand the trimming to the server, through server-side compaction or context editing.